**Q: A colleague told me the Voluum plugin for Claude has bulk CSV tools, but only for updating existing items. True?**

Your colleague is half right. The Voluum plugin's Claude marketplace listing shows bulk CSV tools for creation as well as for updates. Two are for creating: `bulk_create_landers_csv` and `bulk_create_offers_csv`. Three are for updating: `bulk_update_campaigns_csv`, `bulk_update_landers_csv` and `bulk_update_offers_csv`. Landers and offers therefore each appear with both a bulk create tool and a bulk update tool, and campaigns appear with a bulk update tool. That makes five bulk CSV tools listed for Voluum, the performance-marketing tracking and analytics platform, and every one of the five names starts with `bulk_` and ends with `_csv`.